**We installed Claude in Slack this morning and our very first request hit "API rate limits." We can't have used up our allowance already, so did we misconfigure something?**

No, this message doesn't mean anything is misconfigured. In Claude Tag, API rate limits concern the momentary request rate, not accumulated usage. One task makes many API requests in short bursts, so "I hit API rate limits" can appear on an organization's very first request.

The rate limit is also separate from the channel spend limit. A message that mentions a spend limit points to a different problem. For the rate-limit message, wait for the automatic retry, or wait a moment and mention Claude in the same thread.